**Worked example: following a tool call through Claude Code's hook events**

Hooks are handlers that Claude Code runs automatically at lifecycle events. This macOS/Linux configuration attaches a command hook to `PreToolUse`:

```json
{
  "hooks": {
    "PreToolUse": [
      {
        "matcher": "Bash",
        "hooks": [
          {
            "type": "command",
            "if": "Bash(rm *)",
            "command": "${CLAUDE_PROJECT_DIR}/.claude/hooks/block-rm.sh",
            "args": []
          }
        ]
      }
    ]
  }
}
```

Suppose Claude issues a batch of parallel tool calls, and one of them is a Bash `rm` command.

1. `PreToolUse` fires before the call executes. The script reads the event's JSON on stdin and can block the call with output like this:

```json
{"hookSpecificOutput": {"hookEventName": "PreToolUse", "permissionDecision": "deny", "permissionDecisionReason": "Destructive command blocked by hook"}}
```

2. If the script makes no decision, the normal permission flow applies. `PermissionRequest` fires when a tool call needs a permission decision.
3. Should auto mode deny the call, `PermissionDenied` fires, and that includes denials that have no classifier verdict. A handler can return JSON with `hookSpecificOutput.retry: true` to let the model know it may try the denied call again. Claude Code ignores `retry` if the classifier produced no verdict.
4. A call that runs ends in one of two events: `PostToolUse` after a success, or `PostToolUseFailure` after a failure.
5. Once the whole batch of parallel calls has resolved, `PostToolBatch` fires, ahead of the next model call.

Logic that concerns a single result belongs in step 4. Logic that should wait for all the parallel calls belongs in step 5.